Sign Out User, an endpoint of the beta organization Users API on the Claude platform, also ends the OAuth tokens issued to the member for this organization. As a result, apps such as Claude Code must sign in again. This happens in addition to ending the member's sign-in sessions and removing their trusted devices.

```
POST /v1/organizations/users/{user_id}/sign_out
```